If the name or address is wrong on a Claude invoice that has already arrived, the fix can only take effect going forward. For web-purchased Pro, Max, and Ultra plans, Anthropic is unable to change or reissue an invoice after issuing it. The corrected information will appear starting with the next invoice once the subscriber updates the billing details in Settings > Billing.